`check_usage` is one of three tools in Lyrenth, a plugin in the Claude marketplace that reads web pages as clean Markdown. It reports four pieces of information about the user's account: the plan tier, the credits used, the credits remaining, and the reset date. The other two tools, `read_url` and `read_urls`, do the page reading.